Hana maintains a shared HTTP wrapper that her fintech team uses for all calls to Anthropic. A colleague wants to add a call that fetches the workspaces on a telemetry destination's list, and Hana asks which request headers the wrapper should let through.

For the Claude API's List Telemetry Destination Workspaces endpoint, `GET /v1/organizations/telemetry_destinations/{destination_id}/workspaces` in the beta organization API, two headers are listed, and both are optional. `anthropic-version` is a string. `anthropic-beta` is an array of `AnthropicBeta` values. A typical request sets the version and authenticates with a bearer API key:

```bash
curl https://api.anthropic.com/v1/organizations/telemetry_destinations/$DESTINATION_ID/workspaces \
    -H 'anthropic-version: 2026-10-21' \
    -H "Authorization: Bearer $ANTHROPIC_API_KEY"
```

Hana can type the version as a single optional string and the beta values as an optional list in her wrapper.